# Three Enforcement Postures in the ip-legal Cease-and-Desist Skill

The `ip-legal` plugin in Anthropic's `claude-for-legal` GitHub repository includes a skill, `/ip-legal:cease-desist`, whose send mode (`--send`) drafts a cease-and-desist (C&D) letter. The tone of that letter depends on the user's practice profile, a `CLAUDE.md` file written during the plugin's cold-start interview. The skill reads the `Default posture:` value under `## Enforcement posture` in the profile. That value is aggressive, measured or conservative.

| | Aggressive | Measured | Conservative |
|---|---|---|---|
| Tone | Firm letter | Firm but professional | Soft letter framing |
| Deadline | Short, often 7–14 days | Standard, 14–30 days | Longer, or no hard deadline |
| Consequences | Explicit: litigation, statutory damages, fees, injunctive relief | Noted without theatrics | Muted or absent |
| Room to talk | No settlement softening | Openness to discussion if the recipient responds | A "we'd like to discuss" opening |

The three settings differ most in how they treat the possibility of a conversation. An aggressive letter does nothing to soften toward settlement. A measured letter is open to talks on the condition that the recipient replies. A conservative letter begins with an invitation to talk.

Deadlines follow the same gradient. The aggressive and measured ranges meet at 14 days, while the conservative posture has no numeric range and may omit a hard date altogether.

The practice default can be displaced. Where a team uses matter workspaces, the active matter has its own `matter.md` file, and an override recorded there beats the default in the practice profile. A practice that is conservative overall can therefore have one matter handled aggressively. Like every output of the plugin, the resulting letter is a draft for attorney review.